`IMeetingRecordingController`, the Zoom Meeting SDK's recording interface, is shown with six methods in the Windows local recording guide of the partner-built Zoom plugin (anthropics/knowledge-work-plugins). They cover registering an event listener, checking whether recording can begin, starting and stopping a recording, asking for the local recording privilege, and checking whether local recording is supported.

```cpp
SetEvent(IMeetingRecordingCtrlEvent*)
CanStartRecording(bool, unsigned int)
StartRecording(time_t&)
StopRecording()
RequestLocalRecordingPrivilege()
IsSupportLocalRecording()
```